**Blocked by a terminal tab left open**

Diego, a mobile developer, resumed a stopped Claude Code conversation in a terminal tab that morning and forgot about it. Later he selects the same session in agent view, the research-preview list of background sessions opened with `claude agents`, and sees a message beginning `Can't open — this session is running in`.

The message means another process on his machine has the stopped session's saved conversation open. That could be a terminal where he resumed it, as here, or a `claude -p` run. While that lasts, neither agent view nor `claude attach` will open the session.

He can continue the conversation in the tab where it's already running. Otherwise he exits that process, or lets it finish, and then opens the session again.